`platform_workspace_user_profile_attached` is a compliance activity returned by `GET /v1/compliance/activities` in Anthropic's Compliance API. It records that a user profile was attached to a workspace. The consequence of the attachment is that inference requests served by the workspace must name that profile. Two string fields identify what was involved: `user_profile_id` is the tagged ID of the attached user profile, and `workspace_id` identifies the workspace.